We sell to businesses and keep a list of target companies. Am I right that the Vibe.co connection in Claude can aim TV ads at a list like that?

Yes. B2B company lists are one of the targeting options that Vibe.co, a self-serve streaming TV platform, names on its Claude marketplace listing. The listing gives five in all: your own CRM lists, your website visitors, lookalikes, B2B company lists and Walmart Audiences. A business seller might use the company list, while an advertiser retargeting people who came to its site would use website visitors. Claude can apply these audiences when it drafts a Vibe.co campaign for you.